**Q: How is the app laid out that the agent builds from the Canopy build plan?**

The Canopy build plan (`prompts/canopy/BUILD_PLAN.md`) is a project specification for a JIRA-like project management app. It lives in Anthropic's `riv2025-long-horizon-coding-agent-demo` repository, which was built for the AWS re:Invent 2025 demo and is now archived. The plan requires the agent's `generated-app/` directory to be a monorepo using npm workspaces, with five workspaces tied to build phases. The `shared` workspace is the API contract, written first in Phase 1. Phase 2a produces `infrastructure`, the CDK stack, and Phase 2b produces `backend`, the Lambda handlers. The React/Vite app in `frontend` is Phase 3, and the end-to-end tests in `e2e` belong to Phase 4.